Users of the Claude Office add-in who each face a consent prompt at sign-in, or who are blocked outright in a tenant where user consent is disabled, are seeing the result of a skipped admin step on the company's own Entra app. Whatever use case the app was registered for, the claude-for-msft-365-install plugin says the permissions setup must finish at API permissions → Grant admin consent for the tenant.